Lucía wrote a small bot that posts to her team's channel whenever a document in their Claude Security projects changes. Colleagues complain that it pings them for simple renames, and they only care when the wording changes.

The event that her bot reads can separate the two cases. In the Claude Compliance API activity feed (`GET /v1/compliance/activities`), `claude_security_knowledge_document_updated` records a change to a scan project's knowledge document, and its optional `updated_fields` array lists the parts that changed: "content" for the text and "name" for the name. An abridged rename:

```json
{
  "type": "claude_security_knowledge_document_updated",
  "memory_id": "mem_...",
  "updated_fields": ["name"]
}
```

Lucía skips events that list only "name". She still posts events where `updated_fields` is absent or empty, because that means the event did not record which parts were changed, so the text may have been edited.